**Is the Claude Agent SDK's session management tied to a particular frontend? We have a web app now and might add a desktop client later.**

It isn't tied to any UI. Functions such as `list_sessions()`, `get_session_messages()`, `rename_session()`, `tag_session()` and `fork_session()` (in Python, `claude-agent-sdk` v0.1.51 or later) are UI-agnostic. Put them behind a FastAPI route or an Electron IPC handler and you have the backend for a session sidebar, the panel where users browse and reopen past conversations.

The session sidebars in Claude Code Desktop and the VS Code extension follow this same pattern. Keep in mind that the functions read transcripts from the local disk.